**Getting Claude's advice before a skill exists**

To work out what a skill should cover before any instructions get written, describe the idea to Claude in a sentence or two, request help making it useful, suited to what Claude can do and verifiable, and tell Claude not to build it yet. Treat the reply as advice rather than a ruling, because the user understands the work better than Claude and should object wherever the suggestions seem wrong. Claude Academy's AI Fluency for Scientists (beta) course calls this step scoping a skill, a skill being written instructions Claude opens for matching jobs.